The cold-start interview of the `regulatory-legal` plugin (anthropics/claude-for-legal) offers a quick setup and a full setup. The quick one takes 2 minutes and captures role, practice setting and primary regulatory regime. The full one takes 15 minutes and adds the full watchlist, materiality thresholds, feed cadence, policy library index and comment-period sources. A user can upgrade at any time with:

```
/regulatory-legal:cold-start-interview --full
```